Thinking block clearing lowers Claude API spend by taking earlier turns' thinking blocks out of the conversation. Those blocks hold Claude's past reasoning and are billed as input tokens while they stay in the context. Clearing has two costs. The reasoning in the removed blocks is no longer available to Claude, and the prompt cache misses from the first cleared block onward.